**Where a conversational agent's cost comes from**

Each lever for cutting an agent's cost on the Claude API acts through a mechanism, a specific shift in token usage. Anthropic's September 2026 measurements on the retail tasks of tau2-bench, made with the earlier Claude Opus 5 and Claude Sonnet 5, show which mechanisms mattered there.

Repeated input is one. As shipped, the public tau2-bench harness sends the entire conversation uncached each turn. The Claude API skill's `cost-optimize` command had produced a setup with two cache breakpoints, one on the system prompt and one on the latest message. Switching them on for Claude Sonnet 5 at default effort lowered cost per task by 72%, from $0.223 to $0.062 USD. The pass rate slipped from 79.2% to 76.0%. Every cached run landed at or below every uncached run, yet the difference sat inside the 85-to-93-of-114 range of identical cached runs and could not be measured at that sample size.

Output volume and model choice are two more. With caching on, `low` effort took Claude Opus 5 from $0.142 to $0.119 USD, as output tokens fell 34% with calls flat. Moving to Claude Sonnet 5 at `low` reached $0.055 USD, 61% below the start, with 75.4% passed.

Wording had no such effect. Cost followed the number of turns and the cached prefix that each turn re-reads. An edit telling the agent to look up orders after login, instead of asking for an order ID, removed one turn and gained a lookup turn, leaving cost unchanged. Another, on transferring to a human only when asked, fixed 3 cases, broke 10 and was reverted.

The skill's `hillclimb` search builds mechanisms into its rule. It runs one change per round on the full set and keeps it only if the number moved and usage data shows the predicted mechanism. Three empty rounds in a row end the search, and fresh runs re-test the winner.